Over a long weekend, a freelance developer named Priya wrote a new example notebook, corrected a bug in an unrelated one, and tidied some setup instructions. All three edits sit on her laptop, and she would like to send them to the Claude Cookbooks in one submission.

The contributing guide of the anthropics/claude-cookbooks repository asks for something narrower. Its pull request guidelines say "Keep PRs focused", which the guide defines as one feature or fix per pull request. Her new notebook is a feature and her correction is a fix, so they belong in separate pull requests.

The work continues after submission. The same guidelines ask contributors to respond to feedback and address review comments promptly, so Priya should watch each pull request and deal with reviewers' comments soon after they arrive.